**Q: I'm new to administering the Claude Office add-in. What is a "bootstrap endpoint," and who runs it?**

You run it. As the claude-for-msft-365-install plugin describes it, a bootstrap endpoint is an HTTPS GET handler that the admin hosts. When the Claude Office add-in starts up, it calls the handler with the user's Entra token, and the handler returns JSON specific to that user. For that user, the response overrides both the manifest params and the extension attrs, which are the flat per-user string attributes.

The endpoint exists because flat strings can't carry structured config. Settings such as `mcp_servers` and `skills` need real JSON, and the bootstrap response is how you push them to the add-in.